**Fixing missing scopes in a Zoom integration**

When a Zoom REST API call fails for lack of scopes (the permissions granted to a token), the repair starts in Marketplace, where the scopes are added. For User OAuth there is a second step, which is to re-authorize the users. Both steps are given in `common-issues.md`, a troubleshooting file of the Zoom plugin in the anthropics/knowledge-work-plugins repository, as the response to the error `does not contain scopes`.